**Getting an identity token from Okta with a private key**

To federate to the Claude API without storing a shared secret, a workload proves its identity to Okta by signing an RFC 7523 JSON Web Token with its Okta app's private key. That signed token goes in the form field `client_assertion`. Alongside it go `client_assertion_type=urn:ietf:params:oauth:client-assertion-type:jwt-bearer`, `grant_type=client_credentials`, and a granted `scope` such as `anthropic.access`. Okta answers with JSON whose `access_token` value becomes the identity token for Workload Identity Federation. This client authentication method is `private_key_jwt`, and the POST target is the authorization server's issuer URL followed by `/v1/token`.